**`Tool failed: {error}` and `(no output)` in Managed Agents results (Python)**

`Tool failed: {error}` and `(no output)` are the two fallback texts that the Claude Managed Agents reference loop puts in a `user.custom_tool_result`. The first replaces the output when `call_tool`, your async function that executes the tool, raises:

```python
is_error = False
try:
    text = await call_tool(call.name, call.input)
except Exception as error:
    text, is_error = f"Tool failed: {error}", True
```

The exception goes no further and is reported with `is_error` True. The second fills in through `text or "(no output)"`, so the content block is never empty. The loop uses the beta API, Python 3.11+ and `anthropic` 2.19.0+.